What has happened in my case since the clinic last contacted me? What comes next, and when? Do I need to do anything? How do I reach the clinic? A law school clinic's client should find the answers to those four questions in a status update. They are the contents specified for the client-facing mode of the `status` skill, which ships in the legal-clinic plugin of Anthropic's anthropics/claude-for-legal GitHub repository.